You don't have to build a resource by hand to start using Claude in Microsoft Foundry. Creating a Foundry project brings a resource into existence alongside it, and that resource, which holds security and billing configuration, is where Claude models get deployed. Either route carries the same constraint: the resource must sit in an Azure region that offers the particular Claude model you plan to call.